Limiting which MCP servers engineers, projects, and plugins can add to Claude Code takes two managed settings, and leaving one out defeats the purpose. Suppose a platform team declares that only the managed allowlist counts but never supplies a list: every server that passes the denylist then loads. The declaration is `allowManagedMcpServersOnly`, which imposes no restriction by itself. The list of approved servers is `allowedMcpServers`, and the managed settings must contain both for the allowlist to take hold.